Message threads, currently in beta, change who holds the conversation on the Claude API. Normally the Messages API is stateless and the client resends the complete history every time. With a thread, the API keeps the conversation, and each later request includes just the new messages. A thread is best-effort and short-lived, so it isn't durable storage. The application still needs its own copy of the conversation, which it can send in full if the thread is gone.